For Claude Code v2.1.323 or later to hand a user an older plugin release that supports their Claude Code version, it has to find the plugin's release tags, which follow the pattern `{name}--v{version}`. The lookup goes by the name in the marketplace entry, the item in the marketplace catalog that lists the plugin. Use one value in both places, so that the entry and `plugin.json` carry an identical `name` such as `deploy-helper`.